Under the setup token option, the setup component of a Claude Enterprise MCP tunnel stack does every one of these jobs: creating the certificate authority (CA), adding it, issuing the server certificate for the proxy, and renewing that certificate. No other certificate option leaves as much to the setup component. The CA key is held in the deployment, and you still replace the CA in time, as with any option.